**The `invocations` array of `batch_tool`**

`invocations` is the required input of `batch_tool`, the developer-defined tool from the Claude Academy course "Claude with Amazon Bedrock" that lets Claude invoke several other tools simultaneously. It is an array of tool calls. Each item is an object with two required string fields: `name`, the tool to call, and `arguments`, that tool's arguments encoded as a JSON string. The item schema reads:

```json
"items": {
  "type": "object",
  "properties": {
    "name": {
      "type": "string",
      "description": "The name of the tool to invoke"
    },
    "arguments": {
      "type": "string",
      "description": "The arguments to the tool, encoded as a JSON string"
    }
  },
  "required": ["name", "arguments"]
}
```